# How to add an identity provider to a Claude parent organization

These steps apply to parent organizations enrolled in centralized management on Enterprise plans and Claude Platform, where multiple identity providers are in beta. An identity provider is one single sign-on (SSO) application plus its optional SCIM directory sync.

1. **Create it.** On the **Identity providers** tab, select "Add identity provider" and enter a distinct name that users will recognize, such as "SubsidiaryCo Okta". When a domain's users can choose between two or more providers, the sign-in page can show this name to anyone who knows the domain, even without an account. The pencil icon beside the name on the provider's page renames it.
2. **Connect SSO.** Open the provider, select "Configure SSO", and connect your SAML or OIDC application in the setup portal.
3. **Connect a directory if you use one.** Select "Set up directory sync" and connect SCIM in the setup portal.
4. **Route the domain.** On the **Domains** page, verify the domain if needed and select the pencil icon in the **SSO sign-in at** column. Clear the current provider, if any, select the new one, and select "Save". Everyone on the domain gets the new sign-in as soon as you save.
5. **Enforce SSO where needed.** Turn on **Require SSO for Claude** and **Require SSO for Console** domain by domain. A domain that requires SSO with no identity provider blocks its users from signing in.
6. **Map groups to roles.** In each child organization's admin settings, under **User provisioning**, choose SCIM directory sync or just-in-time (JIT) provisioning and turn on **Enable group mappings**. Select + on a role, assign a group, and choose its identity provider. Seat-tier mappings work identically but exist only for Claude Enterprise organizations.